# Similar tasks, different answers: subagent boundary cases in Claude Code

Subagents are isolated Claude instances that each have their own context window and return results to the main Claude Code conversation. Several patterns recommended in Anthropic's April 7, 2026 guide sit close to situations it advises against. These pairs show where the lines fall.

**Many files versus one file.** Updating the same pattern across multiple files suits parallel subagents, and by the guide's account three of them finish in roughly the time one would need. Two subagents editing the same file at once is, in its words, "a recipe for conflict," so tightly coupled changes stay in one context window.

**Clear handoffs versus full dependence.** A pipeline that chains design, implementation and testing subagents with explicit handoffs gives each stage focused context. If every step requires the full output of the earlier ones, however, a single session is usually cleaner than passing state through files.

**Broad research versus a narrow question.** Sending a subagent into unfamiliar code before building a feature yields a synthesized summary in place of twenty raw files. A focused question or quick fix goes to the main conversation, where no delegation overhead applies.

**Independence versus coordination.** A review subagent is useful because it does not know which tradeoffs were considered, which approaches were rejected or which assumptions were made, and so can catch what the main conversation misses. Work in which agents must talk to one another is beyond subagents, which only report back. Anthropic recommends agent teams there, noting that they coordinate across separate sessions and are heavier and more expensive.